**Q: A colleague told me the Socket plugin for Claude only checks npm packages. We write Python and Rust too, so is it no use to us?**

Your colleague is mistaken. The Claude marketplace listing for the Socket MCP server, a dependency scanner built on the Model Context Protocol (MCP), names three package sources: npm, PyPI and Cargo. It adds "and more" without saying which others are covered, so those three are the ones it confirms by name. PyPI serves Python packages and Cargo handles Rust packages, so both of your other languages are included. The listing also says that the audits happen right inside your Claude chats and require "zero setup."